**Q: Anthropic's EU user numbers "fall below the threshold". What threshold?**

The threshold is 45 million, and it comes from Article 33(1) of the DSA. Anthropic compares that figure with its average monthly active recipients in the EU, meaning the average for its online services in the European Union as calculated over a six-month period.

Two DSA articles are involved, and they are easy to mix up. Article 33(1) is where the 45 million threshold is set out, while Article 24(2) is the obligation under which Anthropic publishes information on its average monthly active recipients. In the comparison for the six-month period ending 31 October 2025, Anthropic concluded that its EU average fell well below 45 million.